An agent interface has its own waiting problem: the model may think and call tool after tool before any answer appears. Brief updates between those calls let the user follow along. Certain Claude models write such progress notes, though not all of them do. Where they exist, an application on the Claude API can have them streamed by means of the `display` field on the thinking configuration. A status line naming the current tool is an alternative that the application supplies itself.